A litigator working toward a filing deadline is wary of any recommendation feature. He pictures software appearing without his say, pop-up suggestions halfway through a brief, and the same reminder week after week.

The related-skills-surfacer skill, which suggests community legal skills within the legal-builder-hub plugin of Anthropic's claude-for-legal repository, lists three things it does not do, and they cover his three worries. It does not install anything; on a strong match it only names `/legal-builder-hub:skill-installer [name]` as the command to try a skill. It does not interrupt a task in progress, because surfacing happens at the end of a task and not in the middle. And it does not nag, a limit it states as "One mention per skill, ever." Any suggestion related to his brief would come only after that task ended.